`claude --resume` can start a Claude Code session from a conversation that already exceeds 400K tokens. On a current native 1M model (the Fable models, Sonnet 5 and later, Haiku 5.5, or Opus 4.7 and later), a session started that way uses a default auto-compact window of 1M rather than the usual 400K. That larger window lasts until the conversation compacts.

```text
claude --resume
```